**Q: I've reached the Creating Learning Materials exercise in AI Fluency for Educators. Do I have to explain my whole course to the AI again, and how long will this take?**

You don't need to start over. This exercise, in Lesson 4 of the Claude Academy course, offers two ways to carry context forward. You can continue the course (re)design conversation you had in lesson 2, or you can output a summary of that conversation and use it as input for a new one.

You can also share the course's video transcripts with your AI partner; they are under Lesson resources. The estimated time for the exercise is 50 minutes, and in it you build one or more learning materials on top of that context.